**The `compact-2026-01-12` beta**

`compact-2026-01-12` is the beta that enables server-side compaction in the Claude API, where the API summarizes a conversation itself. It is used together with a `compact_20260112` edit listed under `context_management`. The edit's `trigger` threshold has a floor of 50,000 tokens. Beyond the trigger, the feature has further options, among them `pause_after_compaction` and custom `instructions`.

```typescript
const runner = client.beta.messages.toolRunner({
  // ...
  betas: ["compact-2026-01-12"],
  context_management: {
    edits: [{ type: "compact_20260112", trigger: { type: "input_tokens", value: 50_000 } }]
  }
});
```

This TypeScript tool runner example uses the lowest permitted value.